`mcp__reports` and `mcp__reports__v2`, used as deny or ask rules in Claude Code, each also cover every tool of an MCP server named `reports__v2`. This differs from their behavior as allow rules, where they don't match that server's tools. If you run both a `reports` server and a `reports__v2` server and want to restrict `reports` alone, write one rule per tool in the `mcp__reports__<tool>` form, or rename one of the two servers.